A developer may open the `/model` picker in Claude Code and find list prices per million tokens while `/usage` shows costs at the organization's contracted rates. This is expected behavior: the `modelPricing` managed setting, available from Claude Code v2.1.242, leaves the picker's prices at list price. The figures that the setting does adjust should be treated as estimates too, even when they are calculated from the contract's rates.